# Who owns what in a computer use integration

When a team splits up work on Claude's computer use tool (`computer_toolset_20260801`, a client toolset on the Claude API), the first thing to settle is that Claude never opens a connection to the machine it operates. The team provides a sandboxed computing environment so that Claude's work with applications and the web stays safe, and the team's application stands between Claude and that sandbox.

| Piece | Provided by | Job |
|---|---|---|
| Tool use requests | Claude | Names an action in abstract terms, such as "move mouse" or "take screenshot" |
| Virtual display | Your team | Renders the interface that Claude sees in screenshots |
| Desktop environment | Your team | Gives Claude a consistent graphical interface |
| Applications | Your team | Preinstalled programs that Claude uses for tasks |
| Tool implementations | Your team | Integration code that turns each abstract request into an actual operation |
| Agent loop | Your team | Program that handles communication between Claude and the environment |

The last five rows are the five components of the environment. At run time the application performs four jobs, always in this sequence:

1. It receives Claude's tool use requests.
2. It translates them into actions in the computing environment.
3. It captures the results, such as screenshots and command outputs.
4. It returns those results to Claude.

Whoever owns the tool implementations does the translating in job 2. Whoever owns the agent loop owns the core of computer use: the cycle in which Claude requests actions, the application runs them, and the results travel back. The same implementation guidance holds whether the integration is new or was migrated from the earlier `computer_20251124` tool version.

The tool isn't currently available in Claude Managed Agents.